**I've run SEO for years and suspect two of our pages are competing for the same searches. What does Google Search Console – Automations.app offer for checking that?**

The relevant skill is `gsc-page-query-overlap`. As the plugin's Claude marketplace listing describes it, the skill uses Search Console query-by-page evidence, that is, data showing which pages appear for which queries. It applies that evidence to three possible problems. One is keyword cannibalization, the case you describe, where a site's own pages compete for the same query. The others are URL swaps and unhelpful duplicate landing pages. Note the listing's wording: the skill investigates "possible" cases using the evidence. It belongs to the plugin's set of 12 read-only Search Console skills.